A sports-recap generator runs in a container. The team passes a fresh, valid token at startup as `ANTHROPIC_AUTH_TOKEN`, yet the Claude API answers 401 `authentication_error`. Months ago, someone baked an `ANTHROPIC_API_KEY` value into the base image, and that key has since gone stale.

When both variables are set, the API key wins over the token. The stale key is therefore what fails, even though the token is good. Some older major versions of the Claude SDKs behave a little differently and send both headers.

The fix is to unset the variable that is not meant to be used. This team wants the token, so the startup script drops the key:

```bash
unset ANTHROPIC_API_KEY
```

A team that intended to authenticate with a current API key would do the reverse and unset `ANTHROPIC_AUTH_TOKEN`.